Anthropic's forward deployed engineering (FDE) agent playbook holds that training is not enough on its own for a rollout and that teams should plan for change management too. Its reasoning is that explaining how an agent works often does not change how people work. The playbook advises explaining to each group of users why they should use the agent, covering what gets easier for them, what changes in their day, and what stays with them.